A hard limit that exists only as a sentence inside a skill does not pass review: the limit needs enforcement in the agent's tools. Likewise, a skill that requires extra text in the system prompt is not ready, because skills must add nothing there. The anthropics/single-agent-loop-kit repository lists both conditions under "Shipping a skill" in its CONTRIBUTING-skills.md template, where every item has to be true before review.